**Do hosted images have to be base64-encoded for Claude?**

*Mine already live on a CDN. And could anyone in my company disable linking?*

You can skip encoding: give the `image` content block the `url` source type in place of `base64`. (Amazon Bedrock and Claude Models on Google Cloud (Google managed) accept only base64 sources.)

And yes, linking can be switched off. An organization admin controls **Allow images and PDFs by URL** on the Claude Console's **Capabilities** page. It starts out enabled, and after a change you may wait up to an hour for it to take effect. The setting exists on three platforms only: the Claude API, Claude Platform on AWS, and Claude Models on Google Cloud (Anthropic managed).